# How to register the MCP Inspector with an identity provider

Some identity providers (IdPs) accept only redirect URIs that were registered in advance. These steps prepare such an IdP for the MCP Inspector, which has three clients: web, CLI (command line) and TUI (terminal interface).

**1. Register the CLI and TUI callback.** Before using either client, add this URI at the IdP:

```
http://127.0.0.1:6276/oauth/callback
```

Both clients share this default. It is a dedicated loopback listener, so it does not collide with a web Inspector that is already running. The value is predictable on purpose: you register it once and reuse it.

**2. Register the web callback if you will log in through the web app.** Its form is `<origin you opened the Inspector at>/oauth/callback`, by default `http://127.0.0.1:6274/oauth/callback`, and the main app server's existing HTTP listener serves it. Copy the exact value from the **Redirect URI** field in Server Settings. It follows the page's origin, so opening the Inspector at `localhost` yields a different URI from opening it at `127.0.0.1`.

**3. Check the spelling of the host.** Redirect URIs must match the registration exactly. An authorization server treats `http://localhost:6276/...` and `http://127.0.0.1:6276/...` as two URIs, although both reach one listener.

**4. Tell the Inspector how to identify itself.** For a pre-registered static client, pass `--client-id` and `--client-secret`. The other mechanisms are dynamic client registration, a Client ID Metadata Document (`--client-metadata-url`) and an enterprise-managed IdP. The Inspector uses whichever one is configured.

**5. Log in once.** All three clients implement the full MCP authorization flow and share the resulting tokens on disk, so a login completed in the CLI also works in the TUI and the web app.